A product manager at an HR software firm is listing jobs that a language model could take on with employment data. He wants a real deployment to check his list against.

Aura Intelligence's workforce analysis solution, built on Claude in Amazon Bedrock, provides one. Anthropic's case study lists six tasks that the solution handles. It performs title classification across industries with context preservation. It generates reports automatically and detects anomalies in workforce trends. It runs sentiment analysis of company reviews, and it processes and translates multilingual data. The sixth task is real-time analysis of hiring and exit patterns. A single engineer can manage the entire machine learning pipeline behind these tasks, according to the case study.